A project at an events company has wound down, and the workspace administrator's cleanup script should look at one leftover Claude Tag entry and then remove it. The entry is a target, one of the sub-resources of a Claude Tag bundle, and the Anthropic Python SDK reaches it through the beta `targets` resource. One target lives at /v1/organizations/claude_tag/bundles/{bundle_id}/targets/{target_id}. `retrieve` sends GET to that path and returns a `BetaClaudeTagBundleTarget`. `delete` sends DELETE and returns a `BetaClaudeTagDeletedBundleTarget`, so the two results have different types. Both methods expect `target_id` first and the bundle's ID as the keyword-only `bundle_id`. With `client` as the SDK client:

```python
targets = client.beta.organization.claude_tag.bundles.targets
target = targets.retrieve(target_id, bundle_id=bundle_id)
deleted = targets.delete(target_id, bundle_id=bundle_id)
```